A plugin customize session in Claude begins with Claude looking through your connected tools, such as Slack, email, and Drive, for signs of which systems your team uses. Claude then asks questions to confirm what it found and to fill in what it couldn't determine. Those questions depend on the plugin and on what is already in your workspace. Once you answer, Claude rewrites the plugin's skills to reference your tools, adds the matching connectors, and packages the result for you to save.